**`set -x` and `|| true` in a Claude Code setup script**

Two shell additions help with a failing setup script in a Claude Code cloud environment. Placed at the top of the script, `set -x` lets you see which command failed. Appended to a command, `|| true` keeps that command from failing the script, and it is meant for non-critical commands only. In this sketch, the script names are placeholders:

```bash
set -x
./install-required.sh
./install-optional.sh || true
```